Stage 1 (Default Attack Surface Reduction) of the Claude Security plugin's attack-surface-analysis skill measures its result under the rule "Report numbers, not adjectives". Claude reports the lines of code (LoC) that the gates would make unreachable, determined by reading, both absolute and as a percentage of core LoC, and records what it counted as "core". It also reports the entry points that the gates would close out of the total, each candidate's axis movement (for example 0-click to 1-click), and what the regression suite covers by functionality, noting that the suite has not been run.